**`startVideoCanvasPreview`**

`startVideoCanvasPreview(hwnd)` is the Zoom Video SDK Canvas API call on Windows that shows a self-view preview. It is a method of `IZoomVideoSDKVideoHelper`, which an app obtains from the `IZoomVideoSDK` object through `getVideoHelper()`. The SDK renders straight into the window handle (HWND) passed in. The call returns a `ZoomVideoSDKErrors` value, and the Zoom plugin's Win32 example treats `ZoomVideoSDKErrors_Success` as success, with `m_pZoomSDK` holding the SDK pointer:

```cpp
bool ZoomSDKManager::StartVideoPreview(HWND hwnd) {
    IZoomVideoSDKVideoHelper* videoHelper = m_pZoomSDK->getVideoHelper();
    
    // SDK renders directly to the window handle
    ZoomVideoSDKErrors ret = videoHelper->startVideoCanvasPreview(hwnd);
    return ret == ZoomVideoSDKErrors_Success;
}
```